Farmers renting balers and seed drills talk to a booking assistant for an entire growing season. Its developer knows the old messages need condensing, has never done it with the Claude API, and wants a default that won't have to be revisited soon.

The feature is compaction, which replaces older turns with a summary that Claude writes on the server. The place to start is compaction on demand, and it should be used wherever it is available. Beta status doesn't separate the options, since compaction at a token threshold is in beta too. The difference is coverage: compaction on demand handles more common use cases.

To adopt it, send the `compact-2026-09-04` beta header with the top-level `compaction` parameter when a summary is wanted. Availability needs checking first. Confirm that your platform supports it, and note that it is not available with message threads.